Systems administrator Hana switched a maintenance script to Claude Code's bare mode, the `--bare` flag that shortens startup, and now two things puzzle her. A hook she defined in `~/.claude/settings.json` stopped firing, yet the permission rules from her settings still seem to apply. She wonders whether the file is half broken.

The file is fine. In bare mode, Claude Code still reads settings files and their permission rules, so those rules keep working. What changes is that a hook in `~/.claude/settings.json` won't run, and neither will an MCP server in the project's `.mcp.json`.

If Hana needs an MCP server in a bare run, she supplies it on the command line with `--mcp-config <file-or-json>`. If she needs the hook, bare mode is the wrong choice for that script, because hooks don't run in it even when passed with `--settings`.